Bringing an existing Anthropic spend limit into Terraform requires its ID, a tagged value of the form `spl_...`. That ID replaces the `<spend_limit_id>` placeholder in this example:

```shell
terraform import anthropic_beta_spend_limit.example_beta_spend_limit '<spend_limit_id>'
```

The command shown is `terraform import`, and its target is a resource of type `anthropic_beta_spend_limit`, which the Anthropic Terraform provider, beta pre-release software, uses to represent a configured spend limit.